**`error="insufficient_scope"` without a `scope` parameter**

`error="insufficient_scope"` on an MCP server's `403` response is enough for Claude to recognize step-up, the flow that re-authorizes a signed-in user for more permissions, even when the challenge omits `scope`:

```http
HTTP/1.1 403 Forbidden
WWW-Authenticate: Bearer error="insufficient_scope"
```

Claude then runs its normal scope selection. It looks first at the discovery-time `WWW-Authenticate` scope, next at `scopes_supported` in the protected resource metadata, and last at `scopes_supported` in the authorization server metadata.